**One fast tool, one slow tool: background both?**

*My Claude agent has a tool that lists the packages in a repo instantly and another that runs a test suite for several minutes. With async tools, does everything go to a worker thread now?*

Only the slow one goes there. In an async tool loop on the Messages API, your code treats each tool according to how long it takes. A call to `run_tests`, whose run takes minutes, is started in the background and answered with a running result, a `tool_result` with `"status": "running"`. The final result follows later.

A call to `list_packages` is quick, so the loop answers it right away with a final result, even while tests are still running. Async tools work only on the models that support them.